Lucas joins a new team and tries to install the plugin marketplace that his colleagues use with Claude Code. The plugins never show up, and he can't tell what went wrong or where the failure was recorded.

The quickest route to the answer is a command that Claude Code 2.1.361 added on January 6, 2027:

```
/plugin errors
```

It opens the Errors tab directly, without navigating there first. The release also added advice for one specific cause: when git can't sign in to install a plugin marketplace, the advice is to sign in and restart. That turns out to be Lucas's situation, since git on his new laptop isn't signed in yet. He follows both steps in order, signing in and then restarting.